**Why did `List()` return only some of my batches?**

*I thought `client.Messages.Batches.List()` gave back everything. I'd also like to handle results a page at a time, if that's possible.*

In the Anthropic Go SDK, a `.List()` method fetches one page. Its items are in `page.Data`, and the response object has helpers such as `.GetNextPage()` for moving forward. To page by hand, loop while the page isn't `nil`:

```go
page, err := client.Messages.Batches.List(context.TODO(), anthropic.MessageBatchListParams{
	Limit: anthropic.Int(20),
})
for page != nil {
	for _, batch := range page.Data {
		fmt.Println(batch.ID)
	}
	page, err = page.GetNextPage()
}
if err != nil {
	panic(err.Error())
}
```

Fetch the next page at the end of each pass, then check `err` after the loop. If you'd rather iterate over items with automatic fetching, use `.ListAutoPaging()`.